Tomás, a backend developer at a logistics firm, is writing a helper that looks up the container holding his dispatch agent's saved notes. His first draft puts the container's human-readable label, "dispatch-notes", into the URL.

The beta Retrieve a Memory Store endpoint of the Claude API identifies a store by ID. A memory store is a named, workspace-scoped container for agent memories, and the route `GET /v1/memory_stores/{memory_store_id}` has a single path parameter. That parameter, `memory_store_id`, is a string holding the ID of the store to retrieve, and such IDs begin with `memstore_`.

Tomás changes his helper to accept the `memstore_...` value and place it at the end of the path:

```bash
curl https://api.anthropic.com/v1/memory_stores/$MEMORY_STORE_ID \
    -H 'anthropic-version: 2026-10-21' \
    -H 'anthropic-beta: agent-memory-2026-07-22' \
    -H "Authorization: Bearer $ANTHROPIC_API_KEY"
```